During code review on a lesson-planning tool for teachers, a reviewer reads a Ruby helper that saves files generated by Claude. The helper looks up each file's own name and uses it directly as the location on disk.

The recommended practice with the Claude Files API is different: when saving a download, the developer picks the local path instead of using the file's own name. In the Anthropic Ruby SDK (1.64.0 or later, no beta header), the destination is simply the first argument to `File.binwrite`, so the application can set it:

```ruby
path = "exports/lesson-42-output"
File.binwrite(path, client.files.download(file_id).read)
```

`file_id` is the ID of the generated file, and `client.files.download` fetches it. The helper can drop its name lookup and build `path` from the tool's own naming scheme.